The τ-bench setup guide in anthropics/cwc-workshops sets rules for how Claude Code handles `ANTHROPIC_API_KEY`. It must not ask the user to paste the key into chat or `echo`/`printf` it to a file, because that leaks it into the transcript. It checks programmatically instead:

```bash
python3 -c "import os; print('set' if os.environ.get('ANTHROPIC_API_KEY') else 'missing')"
```

On `set`, a small Python snippet reads the variable and replaces the placeholder in `.env`, never printing the value. On `missing`, Claude Code copies `.env.example` to `.env`, tells the user to edit that line, and does not offer to read the key from any other location.